**I'm writing the Dockerfile for a small synchronous Rust CLI that will talk to Claude. What has to be in the build image, and is there a blocking client?**

The build image needs Rust 1.94.1 or later plus a C compiler. There is no blocking client, because the Anthropic Rust SDK for the Claude API (in beta) is async only, so your CLI needs an async runtime. Add the SDK and Tokio together:

```bash
cargo add anthropic
cargo add tokio --features macros,rt-multi-thread
```

Should the tool also call the Admin API, enable that feature with one more command:

```bash
cargo add anthropic --features admin
```